# Rollout runbook: the Git for Windows OpenSSH client for Claude Desktop

Claude Desktop 3.6556.1 or later can make its SSH remote session connections on Windows with an OpenSSH client that isn't Microsoft's, such as the `ssh.exe` of Git for Windows. Use this runbook only for single-user devices, never for shared ones. Adjusting the `PATH` is no shortcut, because a client placed first there never makes the connection.

**Before you start**

- The client must be an `.exe` file under Program Files or Program Files (x86). From Claude Desktop 4.4212.0, the path must still end up in one of those folders after every link and junction is followed. A client under `AppData\Local` follows a separate per-user setup.
- It must be OpenSSH 8.5 or later and accept the options that Claude Desktop passes, which a current Git for Windows does. Check the version in a Command Prompt window:

```
"C:\Program Files\Git\usr\bin\ssh.exe" -V
```

**Steps, in this order**

1. Install the client first. If the settings arrive on a device that lacks the file, every SSH connection fails, and Claude Desktop's built-in SSH client doesn't step in.
2. In application control policy, allow the client, the `ssh-keygen.exe` beside it, and Claude Desktop's sign-in helpers.
3. Write both values to machine policy:

```
HKLM\SOFTWARE\Policies\Claude
  sshClientPath = C:\Program Files\Git\usr\bin\ssh.exe
  sshTransport  = system-openssh
```

4. If a bootstrap server delivers configuration to your devices, make it return both `sshClientPath` and `sshTransport` to Windows devices. A response without `sshClientPath` cancels your choice of client.